In the TypeScript SDK, `client.beta.environments.create` creates an environment for Claude Managed Agents (beta), which is a reusable configuration template for the containers that sessions run in. It takes a `name` and a `config`. For an Anthropic-hosted container, `config.type` is `"cloud"`, and the `networking` block sits inside `config`, next to `type`:

```ts
const env = await client.beta.environments.create({
  name: "my_env",
  config: {
    type: "cloud",
    networking: { type: "limited", allow_package_managers: true, allow_mcp_servers: true },
  },
});
```